**Worked example: comparing limits with consumption through the Claude Admin API**

A platform team plans to move more traffic into one workspace of its Anthropic organization. It wants to see the organization's rate limits, that workspace's rate limits, and what has been used and spent. The team works in the Python SDK, where the Admin API is found under `client.beta.organization` in releases from August 26, 2026 on.

First come the limits, read at two levels:

```python
org_limits = client.beta.organization.rate_limits.list()
workspace_limits = client.beta.organization.workspaces.rate_limits.list(workspace_id)
```

The first line calls `GET /v1/organizations/rate_limits` and also accepts `model=...` and `group_type=...`. The second calls `GET /v1/organizations/workspaces/{id}/rate_limits` for the workspace whose ID is passed in. A teammate who prefers the terminal runs `ant beta:organization:rate-limits list` and `ant beta:organization:workspaces:rate-limits list`. Both lists are paginated, so a single response should not be treated as complete.

One detail affects parsing. On API version `2026-10-21`, rate-limit responses omit the old `group_type` field without raising an error, and the value is read from `group.type`. The `group_type` query parameter is unchanged.

Next comes consumption. The Usage and Cost Analytics API, which is in beta, serves Console and Claude Enterprise organizations alike. Usage is at `/v1/organizations/analytics/usage`, reached with `client.beta.organization.analytics.usage.list` or `ant beta:organization:analytics:usage list`. Cost is at `/v1/organizations/analytics/cost`, reached with `client.beta.organization.analytics.cost.list` or `ant beta:organization:analytics:cost list`. The older `GET /v1/organizations/usage_report/messages` and `GET /v1/organizations/cost_report` are legacy but still supported; they are not in the SDKs and must be called with raw HTTP.